The memory-management skill in Anthropic's productivity plugin (GitHub repository anthropics/knowledge-work-plugins) treats historical or stale information differently in its two memory tiers. Claude is to remove such information from CLAUDE.md, the short working-memory file that serves as a hot cache. The same information is kept in the `memory/` directory, the full storage tier, rather than being deleted.